**Q: What can I read back from `anthropic_beta_plugin_marketplace`?**

The `anthropic_beta_plugin_marketplace` data source in the Anthropic Terraform provider exposes nine read-only attributes for the plugin marketplace it reads:

- `created_at`, an RFC 3339 timestamp
- `default_installation_preference`
- `id`, prefixed `marketplace_`
- `last_sync_ended_at`
- `last_sync_read_sha`
- `name`
- `owner`
- `source`
- `sync_status`

All of them are strings except `owner`, which holds nested attributes identifying the organization or the member who owns the marketplace. A plugin marketplace's `name` is fixed for its lifetime. To read these attributes, pass the required `marketplace_id` argument.

```hcl
output "marketplace_name" {
  value = data.anthropic_beta_plugin_marketplace.example.name
}

data "anthropic_beta_plugin_marketplace" "example" {
  marketplace_id = "marketplace_..."
}
```